Must an advisor be strictly stronger than the agent it guides in Claude Managed Agents (beta)? No: equals are allowed to pair. What gets refused is an agent whose model is more capable than its advisor, or an advisor model that falls below the minimum capability bar. Either mistake surfaces as a 400 at the moment the agent is saved. The rule behind that error is advisor pairing validation, applied to the `model` in the `advisor` member of the `multiagent` block.